**Instruction quality limits every specialized agent**

The quality of a specialized agent is bounded by the quality of its instructions, so the usual prompt engineering best practices carry over to multi-agent designs. Whatever improves one agent's outputs should be applied to each subagent's system prompt as well. Anthropic makes this point under system prompt specialization in its January 23, 2026 article "Building multi-agent systems: When and how to use them," which says each specialized agent "is only as good as its instructions."